**Which fields can I count on in every hook input?**

I want one logging helper for all events in my TypeScript Agent SDK app. Is `model` always there?

No, `model` is optional. Every hook input type extends `BaseHookInput`, where just three strings are guaranteed: `session_id`, `transcript_path` and `cwd`.

```typescript
type BaseHookInput = {
  session_id: string;
  transcript_path: string;
  cwd: string;
  prompt_id?: string;
  permission_mode?: string;
  effort?: { level: string };
  model?: string;
  context_window?: { context_window_size: number };
  agent_id?: string;
  agent_type?: string;
};
```

Your helper should treat the other seven as possibly missing. Two of them are nested objects: `effort` wraps a `level` string, and `context_window` wraps a `context_window_size` number. `prompt_id` needs Claude Code v2.1.196 or later and is absent until the first user input.